**Q: I heard Anthropic now makes everyone who wants to buy Claude for a company go through an AI agent. Is that right?**

No, the agent is optional. Carl Johnson, a sales development leader at Anthropic, described it in the article "How Anthropic's sales team rebuilt inbound with Claude Managed Agents," dated September 30, 2026. His team built a Claude-powered buying agent on Claude Managed Agents (beta) that takes a prospect from "I want Claude for my company" to a completed purchase. Johnson wrote that the team intentionally left the experience opt-in. Customers choose at the start whether they would like to talk to the agent or to a sales rep, based on their own preference.